**We build a SaaS app on the Claude API and plan to add a zero data retention option. Can it be a toggle that any customer flips on?**

Not an open toggle. Anthropic calls your customers "end customers", and before you offer them zero data retention (ZDR), you have to work out which ones are eligible. An eligible end customer has a direct agreement with you and meets Anthropic's eligibility criteria.

This check covers certain Claude models rather than all of them, so confirm whether the models you serve are included. On a covered model, any end customer who turns out not to be eligible must be served with standard data retention. Your product therefore needs a way to limit the ZDR option to the customers who passed.